**Q: Spent the weekend patching an edge case in Anthropic's Swift package for Apple's Foundation Models. Branch is ready. How long does review of an outside PR usually take?**

For now there is no review to wait for. Claude for Foundation Models, the Swift package that lets Apple's Foundation Models framework use Claude as a server-side model, is in beta, and Anthropic isn't taking pull requests from external contributors during that beta period. The problem you fixed can still reach the maintainers, because bug reports are welcome. Open an issue in the `anthropics/ClaudeForFoundationModels` repository on GitHub (https://github.com/anthropics/ClaudeForFoundationModels) and describe the edge case there.